Remote Control in Claude Code, which lets you steer a session on your machine from a phone or browser, has two requirements: the computer has to stay on, and the `claude` process has to keep running. If you close the terminal or stop the `claude` process, the session goes offline. Sleep is handled differently. When the laptop sleeps or is closed, Claude Code reconnects automatically once the machine comes back online.